# Troubleshooting: no `delete` method on Managed Agents agents (Anthropic Rust SDK, beta)

**Symptom.** Rust code tries to call `delete` on `client.beta().agents()`, and the method cannot be found.

**Cause.** The beta agents resource of the Anthropic Rust SDK, which handles Managed Agents agents, has no `delete`. Its five methods are these:

| Method | Endpoint | Awaited result |
| --- | --- | --- |
| `create(AgentCreateParams)` | `POST /v1/agents` | `BetaManagedAgentsAgent` |
| `retrieve(AgentRetrieveParams)` | `GET /v1/agents/{agent_id}` | `BetaManagedAgentsAgent` |
| `update(AgentUpdateParams)` | `POST /v1/agents/{agent_id}` | `BetaManagedAgentsAgent` |
| `list(AgentListParams)` | `GET /v1/agents` | `Page<BetaManagedAgentsAgent>` |
| `archive(AgentArchiveParams)` | `POST /v1/agents/{agent_id}/archive` | `BetaManagedAgentsAgent` |

**Fix.** The resource offers `archive`. With `params` holding an `AgentArchiveParams` value:

```rust
client.beta().agents().archive(params).await // BetaManagedAgentsAgent
```

**Why the mistake is easy to make.** Managed Agents sessions have both operations. On `client.beta().sessions()`, `delete(SessionDeleteParams)` calls `DELETE /v1/sessions/{session_id}` and returns `BetaManagedAgentsDeletedSession`, while `archive(SessionArchiveParams)` calls `POST /v1/sessions/{session_id}/archive` and returns `BetaManagedAgentsSession`. The other session methods mirror the agent ones: `create(SessionCreateParams)` at `POST /v1/sessions`, and `retrieve(SessionRetrieveParams)` (GET) and `update(SessionUpdateParams)` (POST) at `/v1/sessions/{session_id}`, all returning `BetaManagedAgentsSession`, plus `list(SessionListParams)` at `GET /v1/sessions`, returning `Page<BetaManagedAgentsSession>`.

**Related symptom.** A missing `create`, `retrieve` or `delete` on `client.beta().agents().versions()` has a similar explanation. That resource has exactly one method, `list(VersionListParams)`, which calls `GET /v1/agents/{agent_id}/versions` and returns `Page<BetaManagedAgentsAgent>`.